**The signature in a thinking block**

The signature is a cryptographic token included in the thinking block of a Claude API response that uses extended thinking. A thinking block is the part of the assistant message that holds Claude's reasoning. The signature ensures that the thinking text hasn't been modified. It exists for security: it prevents developers from tampering with Claude's reasoning process, since altered reasoning could potentially lead the model in unsafe directions.